Whenever a Google Cloud workload needs proof of its identity to exchange for a short-lived Claude API access token under Workload Identity Federation (WIF), it makes an HTTP GET from within the workload. The call carries the header `Metadata-Flavor: Google` and two query parameters, `audience` and `format`:

```text
GET http://metadata.google.internal/computeMetadata/v1/instance/service-accounts/default/identity?audience=https://api.anthropic.com&format=full
Metadata-Flavor: Google
```

The service that answers with the signed token for the attached service account is the instance metadata server.